**Q: My coworker at another company has an Extensions option in Claude Desktop settings and I have nothing like it. Is my app broken?**

Your organization may have turned extensions off. An organization can disable desktop extensions, which are local MCP servers that run inside Claude Desktop, and when it does, **Extensions** doesn't appear in settings. It can also leave extensions on while limiting which ones you can install. Check two other things first. Installing a desktop extension requires the Claude desktop app with you signed in to claude.ai. The entry also has two possible locations: under **Settings > Desktop app**, where **Manage** sits next to **Extensions**, or as its own **Extensions** row in the **Settings** menu.